A seller who needs a company's revenue split by business unit and region, or its spending on IT and on research and development (R&D), is asking for what Draup groups under "Account profile and financials". The same category describes the company's line of business, the places where it operates and its overall revenue. These answers come from Draup's proprietary data through the Draup for Sales plugin in the Claude marketplace.